**CLAUDE.md compared with an output style in Claude Code**

CLAUDE.md holds facts and rules about the project and is always loaded in Claude Code. An output style holds a role, tone, and response format; one style is active at a time, and you can switch whenever you want. CLAUDE.md is for whatever is true of the project regardless of style, such as coding conventions, build commands, and project structure. An output style is for the response itself and for things you might want off again: length, format, how much Claude explains, or a different role such as a writing assistant.